**Q: Which marketed or clinical proteins does Binder Gauntlet use as developability references?**

A: The Binder Gauntlet back-tests page lists sixteen marketed or clinical references. They are anakinra, aprotinin, desirudin, ecallantide, bivalent caplacizumab, one single domain of caplacizumab, ozoralizumab, vobarilizumab, brolucizumab, and the KN035 single-domain antibody. The list continues with four Fv constructs, meaning antibody variable regions, from atezolizumab, durvalumab, avelumab and BMS-936559. It ends with Neoleukin-2/15 and the adnectin domain of taldefgrobep alfa. Several entries are parts of a drug and not the whole product: KN035, for example, is the PD-L1-binding domain of envafolimab. Eight research proteins complete the 24-protein panel, and each status comes from public record that was not re-verified.